Long Session, a plugin on the Claude marketplace, runs as local Python and uses no network. Its listing states this in four words: "Local Python, no network." The plugin's work consists of telling Claude to write a handoff document when the context passes a token threshold, checking CLAUDE.md and skill files against size budgets, and adding a measured git and handoff board at session start.